Halfway through a setup checklist, a developer at a language-tutoring app gets stuck. Her company reaches Claude through Claude Models on Google Cloud (Anthropic managed), she wants the lesson-generation agent's scripts to run on company machines, and the step for starting a ready-made worker doesn't apply to her.

On that platform, Claude Managed Agents self-hosted sandboxes are in beta for all models, with one condition: you write your own worker, the process that claims queued sessions and runs their tool calls. It calls the Environments Work endpoints directly and authenticates with Google Cloud credentials, since Claude Console environment keys don't work there.

She grants the worker's identity `roles/claude.user` on the project and keeps its credentials out of reach of tool calls. The worker also needs a unique ID, sent in the `Anthropic-Worker-ID` header each time it polls for work.